**Q: Someone left our team. Which call takes them out of the organization on the Claude platform?**

Use Remove User from the Claude platform's beta organization Users API. It removes a member from the organization:

```
DELETE /v1/organizations/users/{user_id}
```

Put the departing member's user ID in place of `{user_id}`. Remove User should not be confused with Sign Out User (`POST /v1/organizations/users/{user_id}/sign_out`), which signs the member out of Claude everywhere but leaves them in the organization. When the goal is to end the person's membership, the DELETE request is the one that does it.